**I asked Claude something in the main channel view, not in a thread, and later asked a separate question the same way. It seemed to know about the first one. How? And why does it sometimes move into a thread?**

A Slack channel where Claude Tag works at the top level, outside threads, carries one session for the channel itself, separate from every thread's session. That channel session reads the channel's top-level messages and handles top-level @-mentions, so context carries across separate top-level asks in the same channel.

The move into a thread depends on the task. When a request needs investigation, tools, or a longer exchange, the channel session starts a dedicated session in a thread under your message, and that thread binds to its own session from then on.